Two fields come back when a client calls `GET /v1/organizations/compliance_settings` (Get Compliance Settings) on the Claude API. One, `state`, reports whether the organization has the Compliance API enabled and is typed as `ComplianceSettingsState`. The other, `type`, labels the object with the string `"compliance_settings"`. Together they make up the response object named `OrganizationComplianceSettings`.